The Zoom Video SDK for Web reference, part of the partner-built Zoom plugin in Anthropic's `knowledge-work-plugins` repository, has a troubleshooting entry titled "Camera/Microphone Not Working". It names three causes for the problem. The first is that the browser denied permission to use the device. The second is that another app is already using the camera or microphone. The third is that no hardware is available at all.